**Q: I've been treating `usage["total_tokens"]` on the task messages as everything my subagent consumed over its whole run. That's right, isn't it? I'm on the Python Agent SDK.**

No. For a subagent, `total_tokens` covers a single API request. In a `TaskProgressMessage`, sent periodically while the background task runs, it covers the subagent's latest request. In a `TaskNotificationMessage`, sent when the task completes, fails, or is stopped, it covers the final request.

On both message types, `usage` is a `TaskUsage`, a typed dict that reports tokens, tool calls, and elapsed time:

```python
class TaskUsage(TypedDict):
    total_tokens: int
    tool_uses: int
    duration_ms: int
```

Note that `usage` is optional on `TaskNotificationMessage` and defaults to `None`, so test it before indexing.